Estate agents get listing descriptions drafted by Claude Sonnet 5.6 inside their property-marketing software. The developer wrote three sample listings by hand for the prompt, suspects they are too alike, and has nobody free to review them.

Claude can do the review itself. A developer with an initial set of few-shot examples (sample outputs placed in a prompt to steer format and tone) can send the set through the Claude API and ask Claude to evaluate it for relevance and diversity. Claude can also generate additional examples based on that set. The recommended total for the final prompt is 3–5.

```xml
<examples>
  <example>{{LISTING_1}}</example>
  <example>{{LISTING_2}}</example>
  <example>{{LISTING_3}}</example>
</examples>

These examples will guide listings for flats, houses and rural plots. Evaluate them for relevance and diversity, then write two more based on them.
```